`os.replace` is the last step when Python code updates a sandbox credentials file holding a Linked billing customer's OAuth access token (Claude Platform OAuth, beta). It renames a finished new file, created with mode `0600` by `tempfile.mkstemp`, over the old one. The agent therefore never reads half a file. Here `credentials_dir` is the `credentials` directory, `body` is the JSON content, and `profile` names the file:

```python
credentials_dir.mkdir(mode=0o700, parents=True, exist_ok=True)
handle, temporary_path = tempfile.mkstemp(dir=credentials_dir)  # mode 0600
with os.fdopen(handle, "w") as temporary_file:
    json.dump(body, temporary_file)
os.replace(temporary_path, credentials_dir / f"{profile}.json")
```